`image-build/with-repositories.sh` and `image-build/with-egress.sh` ship in the release archive of the self-hosted Claude Managed Agents server, and a custom sandbox image needs both. The first is installed as `/usr/local/bin/cma-with-repositories` and clones the repositories of one session. The second is installed as `/usr/local/bin/cma-with-egress` and directs the session's tools to the egress gateway, when the server runs one. Both installed files must be executable. They run before the worker starts.